**Catching type errors and test failures right after an edit**

Immediate feedback on a change can come from Claude Code hooks, which run commands automatically when events occur. Two project signals point to two such hooks. A test directory signals a hook that runs the related tests on Edit, while a `tsconfig.json` file signals a hook that type-checks on Edit. Claude follows these two pairings when it uses the "Detection → Recommendation" quick reference of the claude-automation-recommender skill, found in the claude-code-setup plugin of anthropics/claude-plugins-official.